**Errors specific to Claude Tag List Bundles**

List Bundles, the beta Claude API method at `GET /v1/organizations/claude_tag/bundles` that lists an organization's Claude Tag Bundles, defines four error codes of its own. Every one of them comes with HTTP status 403:

- `api_key_scope_missing`
- `claude_tag_writes_not_enabled`
- `compliance_configuration_restricted`
- `organization_level_scoped_api_key_required`

The method can return the Claude API's general HTTP errors as well, so these four are not the only possible failures.